Priya, a client service associate, prints packets for the advisors she supports. The review prep arrived as a plain text file, and she needs something she can open in a word processor.

The `/pre-meeting` skill in Anthropic's Claude for Financial Advisors plugin delivers markdown on the first pass. Claude creates a .docx or .pdf, via the docx skill, only when asked, because those heavy formats are materially slower. Conversion is one of the options in Claude's closing message, so accepting it is enough. Before generating the file, Claude is to confirm whether it should cover the latest analysis only or everything in the session, asking once and only where there is real ambiguity. The converted file keeps each research-platform article's title as a link to its `source_url`, just as the markdown has it.